**Every read denied under `dontAsk`: check the leading slashes**

When an agent built on the Claude Agent SDK for Python runs with `permission_mode="dontAsk"` and has every read denied, a path rule with a single leading slash can be the cause. Such a rule is anchored at the settings source and matches no file, and `dontAsk` refuses whatever was not pre-approved. Anchoring at the filesystem root takes two slashes (`//`). The Claude Cookbook's scheduled repository reviewer obtains them by writing one slash before an absolute `repo` path in its `allowed_tools` list:

```python
# repo is absolute, so the rendered rule keeps the double slash.
allowed_tools=[f"Read(/{repo}/**)", "Glob", "Grep"]
```